`ZOOM_MCP_ACCESS_TOKEN`, `ZOOM_DOCS_MCP_ACCESS_TOKEN`, and `ZOOM_WHITEBOARD_MCP_ACCESS_TOKEN` are the environment variables in which the Zoom Plugin for Claude expects bearer tokens for its bundled MCP definitions. They serve the main Zoom MCP server, the Zoom Docs MCP server, and the Whiteboard MCP server, in that order.

```bash
export ZOOM_MCP_ACCESS_TOKEN="your_zoom_user_oauth_access_token"
export ZOOM_DOCS_MCP_ACCESS_TOKEN="your_zoom_docs_mcp_access_token"
export ZOOM_WHITEBOARD_MCP_ACCESS_TOKEN="your_zoom_user_oauth_access_token"
```

The placeholder values show a Zoom user OAuth access token for the main and Whiteboard variables and a Zoom Docs MCP access token for the Docs variable.